The C#, Go, Java and PHP SDKs for the Claude API each include a tool runner, yet none of them supports `compaction_control`, the client-side setting that makes an SDK summarize long conversation history. Their route is server-side compaction at a token threshold, which is compatible with the tool runner. A request opts in by carrying the `compact_20260112` edit in its `context_management` parameter.